**Reading the `get_stock_price` description line by line**

`get_stock_price` is a sample user-defined Claude API tool with this model description:

```json
"description": "Retrieves the current stock price for a given ticker symbol. The ticker symbol must be a valid symbol for a publicly traded company on a major US stock exchange like NYSE or NASDAQ. The tool will return the latest trade price in USD. It should be used when the user asks about the current or most recent price of a specific stock. It will not provide any other information about the stock or company."
```

After naming its job, the text constrains the input to major US exchanges and specifies the output as the latest trade price in USD. It then says when the tool applies and closes with a limitation: no other stock or company information.